The `id` field uniquely identifies a Managed Agents memory store in the Claude API beta on Amazon Bedrock. It begins with `memstore_`, may continue with an optional `local_`, and ends in 24 letters or digits. One example is `memstore_01Wf3kQ8tZxB2mVr7HcJ4aNd`. The full pattern is:

```
^memstore_(local_)?[0-9A-Za-z]{24}$
```